What a decision makes easier, what it makes harder and what the team will have to come back to are written down together in an Architecture Decision Record (ADR) made with Anthropic's Engineering plugin. Each has its own bullet:

```markdown
- [What becomes easier]
- [What becomes harder]
- [What we'll need to revisit]
```

The three bullets sit under the Consequences heading of the template in the plugin's `/architecture` skill, which is kept in the anthropics/knowledge-work-plugins repository on GitHub.